Pick the migration subcommand by the problem in front of you. When edits to message history are invalidating `thinking` blocks and need to be located, measured, and repaired, run `/claude-api preserved-thinking-migration`. When the goal is a stepwise move of Messages API code to a newer Claude model, with attention to behavior shifts and breaking changes, run `/claude-api migrate`. Both come from Anthropic's `claude-api` Agent Skill.